`evaluated_at` and `organization_id` are two string fields of the Claude Compliance API's `SecurityPostureRetrieveResponse`, the object that reports an organization's security controls and their results at one moment. `evaluated_at` uses the `date-time` format and gives the time at which every control was evaluated. `organization_id` holds the organization's UUID.